**Draft pull requests and cloud runs of Claude Code**

Opening a pull request as a draft, or updating one that is still a draft, starts no session under the default behavior of a Claude Code cloud scheduled task (a research preview feature, earlier called a routine). A team that works in drafts and wants the run to begin once the draft is marked ready should set the GitHub trigger's event to **Ready for review** or to **All pull request events**.